Section 6.3 of the NIH-FDA clinical trial protocol template, an asset of the clinical-trial-protocol skill in Anthropic's anthropics/healthcare repository, expects plans for maintaining randomization codes and appropriate blinding. A protocol should give the timing and procedures for planned and unplanned breaking of codes, state when unblinding may occur and who may unblind, and list the criteria for breaking the study blind or a participant code. It should also discuss the circumstances for unblinding one or all participants, such as serious adverse events (SAEs), and name to whom intentional and unintentional breaks are reported.